A platform engineer named Tobias decides that slow model responses through his company's LLM gateway deserve the longest wait possible. His developers work mostly in the Code tab of Claude Desktop on third-party (3P), and he is about to enter the largest number the app will accept.

The key he is editing is `inferenceStreamIdleTimeoutSec`, which adds waiting time when a streaming response sends nothing but keep-alive pings. It is an integer between 300 and 1,800, its default is 300, it has been available since version 1.44121.1, and it applies only to the gateway provider. The maximum of 1,800 would not help his Code tab users. On that tab, 16 minutes of silence ends the session, so any value above 900 has no further effect there. For these developers, 900 is the highest setting that changes anything.